**Answering "how does X work" and "who owns X"**

Two common engineering questions are how a piece of the system works and who is responsible for it. An "Ask the Company" agent in Claude Cowork, built to give engineers plain-English answers, handles both by reading the code itself, the READMEs and the CODEOWNERS files. To make those readable to Claude, add the GitHub connector.